# Decision guide: where should a Claude Code mod put its content?

A mod for Claude Code draws through a `ui.render` hook at a render site, meaning a named place in the interface. The `Pane`, `AbovePrompt`, and `BesidePrompt` sites stay blank unless some mod draws in them, so they are the places for new content.

**You need room for tabs, buttons, or several lines.** Use a pane. It becomes a sidebar beside the transcript in a wide fullscreen terminal and a framed region above the prompt otherwise. Several open panes each receive a tab showing the pane's title.

**You want a row right over the prompt input.** Use the band. Filter on `{ component: 'AbovePrompt' }` and return an element tree, or return `next(e)` when there is nothing to show. On Claude Code v2.1.323 or later, every mod that draws there has a separate row, stacked from the top in the order mods run.

**You want a short status that stays in view.** Use `BesidePrompt`, at the bottom right of the terminal, and keep the text within `e.props.maxColumns` columns. It needs Claude Code v2.1.331 or later. In the terminal it also needs fullscreen rendering, which `/tui fullscreen` turns on at the Claude Code prompt.

**The content belongs in the conversation.** A mod can place a row of its own in the transcript.

**You only want different message bubbles and a different font in the Desktop app.** Style the messages with a theme, which requires no `ui.render` hook.

**The mod must work in the terminal, the Desktop app, and the VS Code extension.** All three support `Pane`, `AbovePrompt`, `AskUserQuestion`, `Spinner`, `UserMessage`, `AssistantMessage`, and the tool call sites (`ToolUse`, `ToolResult`, `ToolGroup`). For any other site, check where it is raised before depending on it.